Government agencies that use Claude in a vendor's product have one prompt that they shouldn't act on right away. An agency applying through the vendor's link for Enterprise Frontier Safeguards (beta) or zero data retention should consult Anthropic first, through support or through its account team, and hold off on beginning until it has done so. The prompt in question is a request from the Verification Portal, Anthropic's site for program applications, for a business check.